**Visual feedback after scrolling in Anthropic's browser-use-demo**

Once a page has scrolled, a screenshot lets the model see what is now in the viewport. Anthropic's browser-use-demo, in anthropics/claude-quickstarts, was changed on 10/14/25 to provide that feedback, bringing scrolling in line with its navigate action. After the scroll, the tool waits 0.5s for the view to stabilize, captures the screenshot and returns it. The change was made to two methods in `browser_use_demo/tools/browser.py`, named `_scroll` and `_scroll_to`.